A staff engineer likes the idea of Claude diagnosing alerts but doesn't want unproven diagnoses appearing in front of responders mid-incident. He wants to judge their quality first.

Anthropic's oncall-kit handles this with a shadow period and one edit to routine 2, the alert-watch routine in `templates/routines.md`. In its live form, the routine has Claude run the triage skill on a new alert and post the diagnosis in the alert's thread. During the shadow period, the team changes "post ... in its thread" to "post ... in {{#review-channel}}", where the placeholder is a channel set aside for review.

The diagnoses that collect there are graded daily per `eval/replay.md`. The engineer pastes the edited routine and grades each day's posts while the alert threads stay free of them. The template also places paging last, after the shadow period.